**Three OpenTelemetry crates for my Rust Claude client: which, and pinned to what?**

*I enabled `opentelemetry-0_33` on the `anthropic` crate. The project has no telemetry setup so far, and I'd like to see spans on stdout first.*

Pin all three to 0.33:

```bash
cargo add opentelemetry@0.33 opentelemetry_sdk@0.33 opentelemetry-stdout@0.33
```

The rule is that the OpenTelemetry crate version has to match the version in the Anthropic Rust SDK feature's name. Because your feature is `opentelemetry-0_33`, the matching version is 0.33, so keep the `@0.33` suffix on each crate rather than leaving the version open. This command gives an application that doesn't use the OpenTelemetry SDK yet the SDK plus a console exporter for printing spans. Watch the spelling: `opentelemetry_sdk` has an underscore, while `opentelemetry-stdout` has a hyphen.